Wanjiru runs the backend for a language school's mobile app. A colleague asks her to issue one long-lasting credential for the video feature so that the app rarely has to request a new one, and she wants to check whether that is advisable.

The credential in question is the Meeting SDK JWT, which the Zoom Meeting SDK React Native wrapper receives as `jwtToken` in `initSDK` for SDK authorization. The Zoom plugin in Anthropic's knowledge-work-plugins repository (`partner-built/zoom-plugin`) advises the opposite of the colleague's request. Its security model says: "Keep JWT short-lived and rotate aggressively."

Wanjiru should issue JWTs with a short lifetime and replace them often. The same security model says to generate tokens server-side only, so her server is where each fresh JWT is produced.